State and local agencies handling protected health information (PHI) or personally identifiable information (PII) are Anthropic's example of the "most other government agencies" that it serves with a specific Claude setup. Customers on Enterprise or the API can use it, and it lets them sign a Business Associate Agreement (BAA). Anthropic calls this setup its HIPAA-ready configuration.